Priya, a freelance web developer, ran a terminal command to link her Notion workspace to her claude.ai account. A warning appeared, the prompt did not come back, and she wondered whether to start over.

She was using `claude mcp add --web` in Claude Code, which adds a remote MCP (Model Context Protocol) server to a claude.ai account as a connector. It needs a claude.ai login and v2.1.330 or later on Pro, Max, or Ultra, or v2.1.332 or later on Team or Enterprise.

By default, the command stops when it prints one of its messages. A few messages are exceptions, and the command continues after them. Examples are `Claude Code couldn't check the claude.ai connector directory`, `Your claude.ai account already has a connector`, `MCP server has the same address`, and `Claude Code can't tell yet whether`. If Priya sees one of these, the command is still running and she can carry on.